An online-store copywriting app wants to show merchants different prompts: "Connect your Claude account" for newcomers and "Reconnect" for those who left. A true-or-false field in the app's database can't tell the two groups apart.

Linked billing in the Claude Platform OAuth beta makes the distinction. The response to `GET /v1/user_profiles/{id}` includes `connection_status.type`, which describes the merchant profile's connection to the app and takes three values.

A value of `connected` means a connection to the app is active, and the Claude Console labels it **Linked**. With `disconnected`, shown as **Unlinked**, the profile was linked earlier and its connections have since ended. The value `not_connected`, shown as **Not linked**, marks a profile never linked to the app.

The app can show "Reconnect" for `disconnected`, "Connect" for `not_connected`, and nothing for `connected`.